The parent organization, together with every organization under it, is what Claude Enterprise groups belong to; no single organization owns a group alone. How many groups an Admin API key reaches depends on the key. One that works across all organizations reaches every group. One issued for a single organization can hold the group scopes, `read:rbac_groups` and `write:rbac_groups`, and with them it reaches the groups available to that organization.